# Decision guide: depreciation, payroll or revenue in the journal-entry skill

Anthropic's finance plugin, in the GitHub repository anthropics/knowledge-work-plugins, has a journal-entry skill that prepares entries with proper debits, credits, supporting detail and review documentation.

**Does the task fit the skill?** It does if you are booking month-end accruals (accounts payable, payroll, prepaid), recording depreciation or amortization, posting revenue recognition or deferred revenue adjustments, or documenting an entry for audit review. Three of its five entry types are sorted below.

**Are you depreciating fixed assets or amortizing intangibles?** Choose `fixed-assets`. The skill has Claude pull the fixed asset register or depreciation schedule and calculate the period's depreciation by asset class and by method: straight-line, declining balance or units of production. Accumulated depreciation is credited, and depreciation expense is debited by department or cost center.

**Have employees worked days for which they have not yet been paid?** Choose `payroll`. Besides those salaries, this type accrues benefits (health, retirement contributions, paid time off) and employer payroll taxes. Bonus accruals are added only if applicable, based on plan terms. Credits go to accrued payroll, accrued benefits and accrued payroll taxes, against debits to salary expense, benefits expense and payroll tax expense.

**Has delivery or performance under a contract taken place?** Choose `revenue`. Claude is told to review contracts and performance obligations, calculate the revenue to recognize based on delivery or performance, and adjust deferred revenue balances. Revenue accounts are credited by stream or category, and the debit falls on deferred revenue or accounts receivable.

The two remaining types are `ap-accrual` and `prepaid`. For any type, the skill says qualified financial professionals should review the entry before posting.